# Memo to a new teammate: why our video agent sometimes leaves its thread

Our agent runs on `claude-opus-5-6` through the Claude API, on a message thread (beta `message-threads-2026-08-12`) with threshold compaction (beta `compact-2026-01-12`). When input tokens reach the trigger, the response carries a `compaction` block with a summary, and we normally create a new thread from it.

Transcodes are async tool calls. Each can produce several `tool_result` blocks, and it counts as running while the latest one before the `compaction` block has `status: "running"`. A thread created from the block keeps no record of running calls and can't accept their later results. Adding the transcode's turns after the block doesn't fix that.

When a transcode is running at the block, we therefore create no thread. We send the whole conversation without `thread`, keep the `compact_20260112` edit, and place the earlier messages first with the block after them.

Please don't delete those earlier messages when the transcode finishes. They stay even after the call ends. Without them the API can't pair later `tool_result` blocks with the call, and the request returns the `unexpected tool_use_id` error.

The long request body overstates the token load. If the block has a summary, only the running call and its latest result among the earlier messages count toward input tokens. Claude still receives both, and the call accepts later results whether or not the block has a summary.

We return to a thread at a later `compaction` block that has a summary and no call running at it. Everything before that block can be dropped. Dropping it also undoes any `tool_addition` or `tool_removal` block among those messages, so check for them before you cut.